A coordinator in a Claude Managed Agents (beta) multiagent session has to know what a specialist is for, what to send it and what will come back. For a concurrency reviewer, that means sending changed file paths plus the invariants that must hold, expecting findings with file:line evidence, and knowing it can spawn several for independent reviews. This information belongs in the specialist's `description` field. A test writer's version, as a Python argument to `client.beta.agents.create`, follows the same job, inputs and output order:

```python
description="Writes and runs tests. Give it the module path, the behavior to pin down, and the test command; it adds test files, runs them, and reports results with output."
```